**Q: Is the claude.ai project breakdown in the Usage and Cost Analytics API generally available to every organization, or is it gated somehow?**

It's restricted in two ways. First, reports by claude.ai project and project tag (a key-value label that your organization puts on a project) work only for Claude Enterprise organizations. Second, the feature is in beta, and its beta header is `analytics-usage-cost-2026-08-24`.

A Claude Console organization can't get these reports. It can still divide up its spend with the Usage and Cost Analytics API, but the unit of that breakdown is the workspace. So check which kind of organization you have before you design anything: on Claude Enterprise you can report by project and project tag, and on Claude Console you break cost down by workspace.